**Comparing Runlayer's Three Security Features**

Runlayer, an enterprise AI platform powered by Claude, describes a situation in which employees run agents and connect MCPs (Model Context Protocol connections) more quickly than security teams can see, while AI leaders must drive adoption and prove return on investment with no playbook to follow. It presents its product as a "golden path" on which every employee can build agents and delegate real work, with security and control built in. Three features carry the security side of that claim.

| Feature | Main job | Details |
|---|---|---|
| Shadow AI Discovery | Detection | Continuously finds unsanctioned AI use, down to individual MCPs and tool calls, with full user attribution |
| MCP & LLM gateway | Routing and control | Sends all MCP and large language model (LLM) traffic through one gateway, with per-connector permissions and human approval for potentially destructive tool calls |
| Runtime Security | Protection | According to Runlayer, guards the business against rogue agent actions |

The rogue actions that Runlayer names as examples for Runtime Security are prompt injection, exposure of credentials and personally identifiable information (PII), data exfiltration and intent drift.

The features differ in the question each one answers. Shadow AI Discovery answers what unsanctioned AI is in use and which user is responsible for it. The gateway answers what path traffic takes, what a given connector is permitted to do and which calls go to a person for approval. Runtime Security concerns harmful actions by agents.

Tool calls figure in two of the three. Shadow AI Discovery detects unsanctioned use at the level of a single tool call, whereas the gateway provides human approval for calls that are potentially destructive.